**`forceLoginOrgUUID` and what a managed profile still controls**

`forceLoginOrgUUID` counts as a key outside the app-behavior keys in a Claude Desktop managed profile (macOS configuration profile, Windows registry policy, or Linux managed settings file). When the profile sets it, or any other key outside that group, a device on the Enterprise Admin Console's configuration still takes these from the profile:

* The network proxy keys
* `disableWslSessions`
* The keys that keep a device on its managed profile
* `isLocalDevMcpEnabled` set to `false`, for local (stdio) servers in the console's managed MCP servers only